**Q: Nightly grading job: some Claude replies aren't a valid answer, and a few have no text at all. How do I tell which fix each one needs?**

Read `stop_reason` on the Claude Messages API response, since it determines the recovery:

- **`max_tokens`:** The response might have no `text` block, so check for this value on your empty cases. Raise `max_tokens` and send the request again.
- **`refusal`:** Claude declined to respond. You can retry the request on another model.
- **Anything else:** Either send the request again or report the failure.

Record `stop_reason` next to each failed item in the job so that the three groups are handled separately and not by one blanket retry.